To give one role-based access control (RBAC) group its Claude Code managed settings, the request is a POST to /v1/organizations/claude_code/managed_settings/rbac_groups/{rbac_group_id}. From Go, you pass the group ID and an `anthropic.BetaOrganizationClaudeCodeManagedSettingRBACGroupSetParams` value, and you get back a `*anthropic.BetaClaudeCodeRBACGroupManagedSettings`. The Anthropic Go SDK names this beta call `Set`, not `Update` or `New`, and places it at `client.Beta.Organization.ClaudeCode.ManagedSettings.RBACGroups.Set`.

```go
// params: anthropic.BetaOrganizationClaudeCodeManagedSettingRBACGroupSetParams
settings, err := client.Beta.Organization.ClaudeCode.ManagedSettings.RBACGroups.Set(ctx, rbacGroupID, params)
```